**Checklist for handing a Claude Sonnet 5.5 integration to a new owner**

A developer who inherits an application that sends `claude-sonnet-5-5` to the Claude API will be asked what it costs, how long it can run and what is known about the model. Work through these steps before the handover meeting.

1. **Confirm the lifecycle status.** Open https://platform.claude.com/docs/en/about-claude/model-deprecations, the Model deprecations page. It lists lifecycle status and retirement commitments for every Claude model, so it also answers the support question for any other model that the application calls. Claude Sonnet 5.5 is Active (legacy), with retirement not sooner than September 28, 2027.

2. **Match the traffic to its rates.** Note whether the application uses the Batch API or prompt caching, then compare against https://platform.claude.com/docs/en/about-claude/pricing. That Pricing page carries the complete list, including the batch discount and caching rates. On Claude Sonnet 5.5, a 5m cache write is $2.50 per million tokens (MTok), a 1h cache write is $4 / MTok and a cache read is $0.10 / MTok. Cache read pricing differs by model, so check it again after any model change.

3. **Pass along the system card.** The system card is Anthropic's report of its safety evaluations of the model. The Claude Sonnet 5.5 card is at https://www.anthropic.com/document/claude-sonnet-5-5-system-card.

4. **Point out its second subject.** Someone who asks what deployment decisions were made for Claude Sonnet 5.5 can be sent to the same card, which records them next to the evaluations.

5. **Raise migration.** Claude Sonnet 5.6 is the current Sonnet model and has the same base prices, $2 / MTok for input and $10 / MTok for output.